# Credentials on the host in Claude Desktop SSH remote sessions

In an SSH remote session, Claude Desktop runs on the user's device while Claude Code runs on a remote host. Claude Code needs an inference credential that works on that host, and an AWS or Google sign-in on the host is one such credential. Three error cards involve this sign-in, and each describes a different state.

**No suitable sign-in exists.** In Claude Desktop 20.12914.0 or later, a host without an AWS or Google sign-in that fits produces the card `Couldn't start Claude Code on <host>`. The card carries its own instructions: either a command to run on the host or the location for the Google credentials file. After following them, the user selects **Try again**.

**The sign-in didn't work.** The card `Claude Code on <host> couldn't sign in to your model provider` (earlier versions say `to AWS`) covers two cases. Either the host's AWS or Google sign-in yielded no working credentials, or the provider refused the request. Open a terminal on the host, confirm that the AWS profile or Google credentials file exists and has permission for the provider, and sign in to AWS or Google again. The user then selects **Try again**.

**The session depends on a launcher.** A launcher is a program that the host names to start Claude Code. "This session needs your organization's launcher" means that one started this session or the session it was made from. Continuing requires that the host still names the launcher and that `claudeCodeProcessWrapperEnabled` is on. Claude Desktop displays this card only when a new session is able to use an AWS or Google sign-in on the host, so the user can also select **New session**, which uses that sign-in if the host has one.